**Does every level under `sources.model` come with an ID? I assumed `default` would have one too.**

No, two of the six levels have none. In the Anthropic Terraform provider's `anthropic_beta_claude_tag_slack_channel` data source, which describes a Slack channel set up for Claude Tag, the `default` and `slack_default` levels list no attributes of their own, under either `sources.model` or `sources.reply_mode`. Identifiers appear only in the other four. `slack_channel` and `slack_parent_channel` each hold a `slack_channel_id`, `slack_workspace` holds a `slack_workspace_id`, and `slack_grid_channel` holds a nested `slack` attribute containing Slack's own `channel_id` and `workspace_id`.